When a Workspace uses no External Storage for the data retained by Anthropic's safeguards systems, that data lands in Anthropic's storage, or in the cloud provider's storage if the Workspace is on that provider's platform. The `anthropic_beta_workspaces` data source in the Anthropic Terraform provider calls this case `internal`. When the retained data is instead sent to an External Storage, identified by `external_storage_id`, the case is called `external`. Each is a nested attribute of `safeguards_storage`, inside `items.inference_data_privacy`.